# Release checklist for a Compliance API export client

Confirm each item before a client that reads claude.ai content for a Claude Enterprise organization goes live.

- [ ] **File requests use the right URL and headers.** A file from a message's `files` array is fetched like this, and an ID from `generated_files` swaps the `files` path segment for `generated-files`:

```bash
curl --fail-with-body -sS \
  "https://api.anthropic.com/v1/compliance/apps/chats/files/$FILE_ID/content" \
  -H "x-api-key: $ANTHROPIC_COMPLIANCE_ACCESS_KEY" \
  -H "anthropic-version: 2026-10-21" \
  --output "saved_copy.pdf"
```

- [ ] **Artifact checks hash the text only.** Get artifact metadata derives `size_bytes` and `md5` from the version's text encoded as UTF-8. The client compares them with the `content` value of the artifact content response, not with the full body.
- [ ] **Claude Docs documents are discovered.** They come from List code artifacts, identified by an `artifact_type` of `claude_docs`. The client accepts an empty `versions` list and a `null` `published_version_id` for them.
- [ ] **Claude Docs downloads are unpacked.** `GET /v1/compliance/apps/code/artifacts/{artifact_id}/content?multi_file_format=zip` delivers the current text as a ZIP archive containing a Word (.docx) file for every tab that holds text. The release notes for the client state that this capability is in beta and that comments, uploaded files and edit history are excluded.
- [ ] **Tag key names can be resolved.** Tags are labels, such as a cost code, that users set on chats. The Activity Feed's `claude_chat_tags_updated` activity carries only the `tkey_` IDs of changed keys, with no key text and no values. If the client displays key names, it holds an Enterprise Admin API key with the `read:project_tags` scope and gets each tag key by its ID.